Marta leads a data team at a publisher and needs one narrow figure: the tokens that the translation pipeline's key used on a single day in March. The organization-wide totals are too broad to help.

On the Usage page of the Claude Console (platform.claude.com/usage), four selections narrow the view:

1. Select a Workspace, or choose "All Workspaces".
2. Select a model, or choose "All Models".
3. Choose a month, or narrow to a specific month/day.
4. Select an API key, or view data for all keys.

The chart and the statistics update to match these selections. Marta picks the Workspace where the pipeline runs, leaves the model on "All Models", narrows to the March day, and selects the pipeline's key. She needs the Developer, Billing, or Admin role to open the page.